# Briefing: Operation IDs in the Zoom Conference Room Connector API

**Where the list lives.** The file `skills/rest-api/references/crc.md`, part of `partner-built/zoom-plugin` in Anthropic's knowledge-work-plugins GitHub repository, pairs each Conference Room Connector endpoint with an operation ID, the identifier listed for one method on one path. By its own description, the file is the authoritative endpoint inventory for this product area and a mirror of the official Zoom API Hub OpenAPI document.

**Why exact copying matters.** The IDs do not share one naming style, so an ID for one resource cannot be reliably guessed from another.

**Listing.** Managed rooms use `ListManagedRooms` for `GET /crc/managed_rooms`, and room templates use `ListRoomTemplates` for `GET /crc/room_templates`. API connectors add a prefix: `GET /crc/api_connectors` is `GetListAPIConnectors`.

**Creating.** A POST to the same three paths is `CreateaManagedRoom`, `CreateaRoomTemplate` and `CreateAPIConnector`. The first two embed a lowercase "a", and the third does not.

**Reading and updating one item.** At `/crc/managed_rooms/{deviceId}`, GET is `GetaManagedRoom` and PATCH is `UpdateaManagedRoom`. At `/crc/room_templates/{templateId}`, the pair is `GetaRoomTemplate` and `UpdateaRoomTemplate`. At `/crc/api_connectors/{connectorId}`, it is `GetAPIConnector` and `UpdateAPIConnector`.

**Deleting.** DELETE requests go to those same single-item paths. Two of the IDs are lowercase after the first letter, `Deleteamanagedroom` and `Deletearoomtemplate`, while `DeleteAPIConnector` keeps its capitals.

**The participant code.** The Participant tag's one operation, `GET /crc/participant_identifier_code`, gets the participant identifier code. Its ID, `get_participant_identifier_code`, is written in lowercase with underscores.